A support-operations engineer at a telecom company has an approved ticket to remove one claude.ai chat from the company's Claude Enterprise organization, and she wants a shell command for her runbook.

The Compliance API's Delete chat endpoint does this with a `DELETE` request to `/v1/compliance/apps/chats/{chat_id}`, where chat IDs look like `claude_chat_...`. The request carries a Compliance Access Key in `x-api-key` and the header `anthropic-version: 2026-10-21`:

```bash
curl --fail-with-body -sS -X DELETE \
  "https://api.anthropic.com/v1/compliance/apps/chats/claude_chat_01H5CWunD7RpVJ5bHa8RCkja" \
  -H "x-api-key: $ANTHROPIC_COMPLIANCE_ACCESS_KEY" \
  -H "anthropic-version: 2026-10-21"
```

The key must have the `delete:compliance_user_data` scope. This call permanently deletes the chat, its messages and any attached files. Her runbook can reuse the pattern for deleting files, project documents and projects, since only the URL changes.